**I'm new to mcpdo and noticed a background process called mcpdod. How do I see what it's doing, and do I have to shut it down myself?**

`mcpdod` is the local daemon that holds connections for `mcpdo`, the experimental connection client in the MCP Inspector package. Two commands manage it:

```bash
mcpdo daemon status
mcpdo daemon stop
```

`daemon status` tells you whether a daemon is running and shows its connections and its idle countdown. `daemon stop` closes every connection and stops the daemon. Manual shutdown usually isn't needed, because the daemon exits on its own about a minute after its last connection closes. By default all your shells share that daemon, so stopping it also closes connections opened from other terminals.